**Role-specific summaries of a Claude-drafted AI policy**

Role-specific summaries are condensed versions of an AI policy that Claude writes on request for particular groups of staff. They make the policy more actionable, since different staff need different levels of detail. Example prompts are "Create a one-page summary for program staff focused on beneficiary data protection" and "Draft guidelines for development team covering donor communications and prospect research."